A reviewer who wants evidence that a self-hosted Claude Managed Agents server talks only to its documented destinations starts by turning those destinations into concrete hosts: which host serves model calls in this deployment, which one holds the database, which Git hosts are allowed, and so on. Any host contacted by the server that falls outside this set is what the review looks for. The place to look is the log of your egress proxy or firewall.